**Worked example: a newsletter, a test and an SMS follow-up**

Suppose that an online store uses Klaviyo and has added the Klaviyo Skills – Automations.app plugin to Claude. A marketer there wants to send a product newsletter, compare two versions of it, and follow up by text message. Three skills in the plugin, as its marketplace listing describes them, fit the three parts of that job.

**Part 1: the draft.** The newsletter falls to `klaviyo-campaign-drafts`, the skill for drafting a Klaviyo email campaign or newsletter. Wording is only one of five elements that the listing names. The full set is copy, targeting, exclusions, dynamic fallback and pre-send QA, so the draft addresses who is targeted and who is left out as well as what the email says.

**Part 2: the test.** To compare the two versions, the marketer uses `klaviyo-ab-testing`. This skill designs and interprets tests with a clear hypothesis, which is the claim being tested, and a decision rule, which states how the result will be acted on. The newsletter is a campaign test, and the same skill also handles flow tests and form tests. Because interpretation is part of its description, it applies again once results exist.

**Part 3: the text message.** Adding SMS brings in `klaviyo-email-and-sms-coordination`, which plans email and SMS touches in Klaviyo as a coordinated set. The listing attaches a condition to that planning: channel permissions and frequency controls are not treated as interchangeable. In this example, the permissions and frequency controls for the newsletter would therefore not be taken to stand in for those of the SMS follow-up.